**Q: My Admin API key has `read:spend_limits` for our Claude Enterprise org. I assumed that also covers cost reports by member. Does it?**

It doesn't. The cost endpoint belongs to the Usage and Cost Analytics API and additionally requires `read:analytics`. You don't need a second key, though. One Admin API key can hold the scopes of every API that your job calls, and the primary owner selects those scopes when creating it.

The two APIs work in sequence. The cost endpoint reports your organization's spend across a date range and can group it by member, so it shows you whom to examine. The Spend Limits API's `GET /v1/organizations/spend_limits/effective` then returns the limit that applies to each of those members.